After twelve years of typing out every function himself, a backend developer asks a mentor what his working day might look like if machines take over much of the writing of code.

One forecast comes from Anthropic's 2026 Agentic Coding Trends Report. Anthropic predicted that engineers who, only a few years earlier, wrote every line of code would increasingly orchestrate long-running systems of agents. Orchestrating here means directing AI coding agents rather than doing each step by hand. In this picture the agents handle implementation details, and the purpose is that engineers can focus on architecture and strategy.

For this developer, the prediction points to a shift in where his time goes: less on implementation details, more on how systems are designed. Anthropic offered it as a prediction about 2026, not a certainty.